**"Agent Integration" pattern**

"Agent Integration" is a pattern for Claude Code plugin commands in which the command delegates a complex task to an agent that the plugin provides, naming that agent in the prompt. The plugin-dev command-development skill in Anthropic's claude-plugins-official repository illustrates it with `commands/deep-review.md`, where `@$1` references the file or directory passed as the first argument:

```markdown
Initiate comprehensive code review of @$1 using the code-reviewer agent.
```

The prompt ends with a note on how the agent starts: "This uses the Task tool to launch the plugin's code-reviewer agent for thorough analysis."